**Why is revealing a tunnel token a POST and not a GET?**

*This bugs the REST purist in me. Reveal Tunnel Token in the Claude API only reads a value, so shouldn't it be a GET?*

The method is deliberate. The Claude API's Tunnels API exposes Reveal Tunnel Token as `POST /v1/tunnels/{tunnel_id}/reveal_token` so that the connector token does not appear in intermediary access logs. That token runs the tunnel and has to be treated as a credential. Using POST here doesn't mean each call produces something new: repeated calls return the same value until the token is rotated. The Tunnels API is in research preview, requires the `anthropic-beta: mcp-tunnels-2026-06-22` header, and may change without a deprecation period.